`error.details.error_code` is the location in the response body where the Claude API's beta Update API Key endpoint (`POST /v1/organizations/api_keys/{api_key_id}`) reports its endpoint-specific error codes. Values listed for it are `org_api_key_limit_exceeded`, `workspace_api_key_limit_exceeded`, `api_key_requester_unconfirmed` and `sandbox_egress_restricted`. Beyond those four, the endpoint can also return the general HTTP errors of the Claude API, as any method can.